**Full loading versus surface-dependent loading**

The same plugin may load a different set of components depending on where a member uses it, for example in claude.ai chat compared with Cowork. That surface-dependent behavior applies to plugins that a Team or Enterprise organization rolls out through organization settings on claude.ai. The rollout route in which all of a plugin's components load is Claude Code managed settings, which has Claude Code install the plugin on developers' machines.